**Under what conditions does the Claude API give up on a `fallbacks` list before reaching the end?**

Server-side fallback (beta) cuts the list short and hands back the refusal in two situations.

The first is an excluded category. If the requested model or any fallback model refuses in a category that's excluded from server-side fallback, that refusal is returned and no further models are tried.

The second involves schemas. The API can accept a request whose schema it can't enforce on one of your fallback models. No attempt runs on that model, and the entries after it don't run either.

So if you use structured outputs with a schema, plan for requests that get no fallback, and handle the refusal in your code.